**Checking that a registered server answers**

Akira, a platform engineer, registered a local tool server with Claude Code and then tidied up his terminal windows. Before demonstrating it to his team, he wants to know whether the connection still works.

His program is an MCP server, which gives Claude tools it can call. Claude Code's `claude mcp list` lists registered servers and connects to each one to check its health. He runs it from the folder where he added the server, because entries are saved per project folder by default:

```bash
claude mcp list
```

A working server shows as connected:

```text
Checking MCP server health…

quickstart: http://localhost:3000/mcp (HTTP) - ✔ Connected
```

If a local server shows an error instead, Akira should check that its process is still running. For him that process is `node server.mjs`, the command that starts his JavaScript server in its own terminal.